A ticket lands on network engineer Oluwaseun's desk: all outbound traffic goes through his proxy, and the platform team's coding sessions hang on their opening message. They ask what he needs to change.

The team runs a Claude Code self-hosted environment (public beta on Team and Enterprise plans), whose runners serve cloud sessions inside the network. Each session receives its messages through this request:

```text
GET https://api.anthropic.com/v1/code/sessions/<session-id>/worker/events/stream
```

Oluwaseun should set the proxy up in two ways:

* **No buffering.** The response, whose content type is `text/event-stream`, must pass through as it arrives.
* **No early cutoff.** The response can stay open for up to an hour, and the proxy must allow that. Any idle timeout should be well above 15 seconds, because Anthropic sends a keep-alive at least that often by default.

A new session in which Claude answers confirms the change.